**How to page through Claude Platform usage analytics with curl**

These steps read token and request counts from the Usage and Cost Analytics API (beta) over raw HTTP.

1. **Pick the credential.** A Claude Console organization uses an Admin API key or an `org:admin` OAuth token. A Claude Enterprise organization uses a `read:analytics` key.

2. **Choose a valid range.** `starting_at` is mandatory. It cannot be earlier than 2026-01-01 or more than 456 days in the past. A single request covers 31 days at most, or 24 hours when the buckets are `1m` wide, so a longer period needs several requests.

3. **Add the beta header and `--globoff`.** Every request needs `anthropic-beta: analytics-usage-cost-2026-08-24`, and curl needs `--globoff` for the `[]` in names like `group_by[]`. In this Console example, `START` and `END` hold the range and `ANTHROPIC_API_KEY` holds an Admin API key:

```bash
curl --globoff \
  "https://api.anthropic.com/v1/organizations/analytics/usage?starting_at=$START&ending_at=$END&group_by[]=model&limit=1000" \
  -H "x-api-key: $ANTHROPIC_API_KEY" \
  -H "anthropic-beta: analytics-usage-cost-2026-08-24"
```

4. **Set the page size.** `limit` counts rows. It defaults to 20 and goes up to 1,000.

5. **Follow the cursor.** While the response's `has_more` is true, send the request again with identical parameters and append `page=<next_page>`, using the `next_page` value from the response.

6. **Handle HTTP 410.** This status means the data refreshed and the paging cursor expired. Begin again from the first page, without a `page` parameter.

The SDKs and the `ant` CLI send the beta header and fetch further pages on their own, but an SDK iterator can still hit the 410 and needs the same restart.